Years ago, a ticketing platform for small theaters standardized on its own Ruby HTTP wrapper, and its requests to the Claude API go through that wrapper with no Anthropic SDK involved. The backend is traced with OpenTelemetry, and the maintainer wants Claude's side of each request tied to the checkout trace that caused it.

When Ruby code calls the Claude API without the Anthropic SDK, whether over raw HTTP or through another client, the link is made in the request headers. The application injects the trace context of the active span (the timed operation currently in progress) into them:

```ruby
OpenTelemetry::Trace::Propagation::TraceContext.text_map_propagator.inject(headers)
```

The wrapper runs this line on its `headers` while the application's span is active, then sends the request. Code that does use the Anthropic Ruby SDK connects differently, by calling the SDK inside a `tracer.in_span` block.